The growth-pulse skill in Anthropic's Small Business plugin forbids inventing attribution, meaning the link between a marketing campaign and the revenue credited to it. If a campaign's revenue can't be traced, Claude is instructed to say that the attribution is unavailable rather than assign revenue on a guess. The skill gives its reason in one sentence: "Fake attribution has moved real budgets." The rule bears on the campaign return view, which compares spend with attributed revenue per campaign.